**Claude Managed Agents on Bedrock from C#**

Developers who want Claude Managed Agents on Amazon Bedrock from a C# codebase need the release of the Anthropic C# SDK's Bedrock package that introduced that combination. Support for it was reported on 2026-12-01, in version 1.1.0 of Anthropic.Bedrock. Version 1.0.0 from 2026-10-21, and everything before it, came out ahead of this feature.